**Ultrareview posting depends on the open session**

In an interactive Claude Code session, ultrareview (the research preview cloud review run with `/code-review ultra`) begins posting to a `github.com` pull request at the moment its findings arrive. Your choice to post is held in that session alone. Leave the session running until the review completes. Should it end earlier, Claude Code posts nothing, and resuming the conversation afterward doesn't bring the post back. Posting requires Claude Code v2.1.227 or later.